# Desktop extensions in Claude Desktop

The Model Context Protocol (MCP) lets Claude use tools that a server provides. A server can be remote, added to Claude by its URL, or it can run on your own computer. The local kind is a desktop extension: an MCP server packaged with MCPB (MCP Bundles) that runs on your device inside Claude Desktop.

A desktop extension fits two situations. In the first, Claude needs local tools that don't depend on an internet connection. In the second, you need a custom integration with an internal tool.

Two conditions govern installation. You must be signed in to claude.ai in the Claude desktop app, and your organization must permit it. An organization can switch extensions off altogether or restrict which ones members may install. Where extensions are switched off, settings show no **Extensions** entry at all.

An extension can reach you as a `.mcpb` file. To install it, open the Extensions page: go to **Settings > Desktop app** and select **Manage** next to **Extensions**, or, if your **Settings** menu has its own **Extensions** row, select that row instead. Drag the `.mcpb` file onto the page, and Claude opens a preview of the extension. Select **Install** and confirm. From then on the extension is listed on the **Extensions** page.